**Stop the tunnel stack immediately, but only after Archive**

The step called Stop the tunnel stack immediately has a strict starting point in a Claude Enterprise MCP tunnel compromise: the moment the Owner has archived the tunnel. The engineer runs the stop commands as soon as that happens and never earlier. Stopping first could leave an attacker's tunnel client as the only one connected. The commands cut open calls when they run.